**Q: Can I give Claude the advisor tool alongside web search and my own functions, or does it have to be the only tool?**

They can all share one request. The advisor tool (beta, header `advisor-tool-2026-03-01`) lets a faster executor model consult a stronger advisor model mid-generation, and it composes with both server-side and client-side tools. Put every definition in the same Messages API `tools` array. This Python example lists web search, the advisor and a custom bash tool:

```python
tools = [
    {"type": "web_search_20250305", "name": "web_search", "max_uses": 5},
    {"type": "advisor_20260301", "name": "advisor", "model": "claude-opus-5-6"},
    {
        "name": "run_bash",
        "description": "Run a bash command",
        "input_schema": {
            "type": "object",
            "properties": {"command": {"type": "string"}},
        },
    },
]
```

Here the custom tool is described by `name`, `description` and `input_schema`, while the other two are identified by a `type`.